`git worktree add`, `git worktree move` and `git worktree remove` began to fail when run as sandboxed shell commands in Code sessions with Claude Desktop v5.11492.5 (2026-11-13). The same release made a commit fail when it was attempted in a worktree that the session was neither started in nor given. Both restrictions were reported for shell commands that run inside the sandbox.